**Q: Am I right that the memory tool's `delete` and `rename` commands in Claude's beta Messages API apply to whole directories too, and that they use different path fields?**

That's right on both counts. The `delete` command (`BetaMemoryTool20250818DeleteCommand`) takes a single `path`, which is the path to the file or directory to delete. The `rename` command (`BetaMemoryTool20250818RenameCommand`) takes two strings: `old_path`, the current path of the file or directory, and `new_path`, its new path.

```json
{ "command": "delete", "path": "drafts" }
```

```json
{ "command": "rename", "old_path": "drafts", "new_path": "archive" }
```

`rename` has no plain `path` field, so code that handles both commands needs to read `old_path` and `new_path` for a rename and `path` for a delete.